**Claude Tag read-only mode as a companion to API management**

Claude Tag read-only mode is meant for organizations whose settings for Claude in Slack are managed through the Claude Tag API (beta, Claude Enterprise only). Ordinarily, a person editing in claude.ai or Slack replaces an API-set value just by changing it afterward, since the later change wins. The mode counters that by stopping most manual changes. "Most" is the limit of the guarantee: some manual changes remain possible.